Seeing present activity and trends, in addition to past events, is what the top level of logging adds in Anthropic's Zero Trust guide for AI agents. An organization gets there by sending agent logs continuously to centralized security monitoring, matching what agents do against other security events, and turning on real-time alerts for suspicious patterns. The guide labels this capability "Real-time streaming to SIEM with correlation capabilities" and lists it as Advanced-tier action logging, above the immutable audit trails of the Enterprise tier.